The Prior Authorization Review skill in the anthropics/healthcare repository defines eleven placeholders that are common to all of its notification letter types: approval, denial and pend. A placeholder is a bracketed token in a custom template that the skill replaces automatically. The common set is:

```
[DATE]
[PROVIDER_NAME]
[PROVIDER_NPI]
[MEMBER_NAME]
[MEMBER_ID]
[DOB]
[SERVICE_DESCRIPTION]
[CPT_CODES]
[ICD10_CODES]
[POLICY_ID]
[POLICY_TITLE]
```